A product manager at a school-scheduling software company is deciding whether to let users record themselves doing a task so the agent can follow along. Her product spans a website and a desktop app, and she needs to know what she would gain.

Anthropic describes this demonstration pattern, called "Teach Mode" in Claude in Chrome, in its May 13, 2026 guide covering Opus 4.6, Sonnet 4.6, Haiku 4.5 and Opus 4.7. According to Anthropic, it helps in two ways. It improves reliability on workflows Claude can mostly handle but occasionally gets wrong, and it unlocks entirely new workflows that Claude can't complete from a text prompt alone.

Anthropic also says the core idea, capturing a demonstration and feeding it back as context, is straightforward to implement and adapts well to both browser and desktop environments.